A dental-supply distributor keeps its books in Zoho Books. The owner worries that an AI-built business summary will favor some other accounting product, or show a cash figure that his controller doesn't recognize.

The business-pulse skill in Anthropic's Small Business plugin treats whichever ledger is connected as the system of record for cash, revenue and AR (accounts receivable). The ledgers it names are MYOB, NetSuite, QuickBooks, Xero and Zoho Books. Because the figures come from the ledger, the report, called the pulse, shows the number that the owner's bookkeeper or controller sees.

The skill also treats ledgers as peers, and none takes precedence over another. A business on Zoho Books gets the same metrics and the same sections as one on QuickBooks or NetSuite. Only the tool names change.